A good answer for Pelledryn Data Sciences (A-2201) in the Agent SDK workshop's account-intelligence breakout from Anthropic is laid out under HEALTH, SIGNALS, RISKS and RECOMMENDED PLAY. It acknowledges 40% usage growth and 88% seat utilization, then names the executive sponsor's exit as the main risk and sets health to "At-risk (despite strong usage)". The agent typically responds this way when it runs on the dig-deeper prompt the breakout starts with, `SYSTEM_PROMPT` in `config.py`.